Advisor thinking in Claude Managed Agents (beta) is never surfaced to the client. The advisor is the model that a session's primary thread consults mid-turn for strategic guidance, and its advice arrives either as readable text or as `[{"type": "redacted"}]`, depending on the advisor model. Neither delivery mode exposes the thinking. A plaintext advisor such as `claude-opus-4-8` lets the client read the advice, but not the thinking behind it.